Aiko maintains a spreadsheet that tracks her company's Claude Enterprise spend by product. Part of the staff has moved to unified Claude, which brings chat and Claude Cowork together in one conversation. Her chat and Cowork rows now look smaller, and she wonders whether people stopped using them or the billing rules changed.

The likely explanation is a change in reporting. Once a member has unified Claude, most of their chat and Cowork usage is reported on its own line, named "Chat and Cowork unified". How usage is counted or billed does not change. To compare spend before and after the move fairly, Aiko adds a row for "Chat and Cowork unified" and reads it alongside the older chat and Cowork figures. She keeps the older rows too, because the new line carries most of a moved member's chat and Cowork usage, not necessarily all of it.